# Review Questions for a Zoom Contact Center Web Integration

A reviewer can check an integration against "Web Lifecycle and Event Model", the Contact Center web reference in the Zoom plugin. The plugin is a partner-built Claude plugin found in the anthropics/knowledge-work-plugins GitHub repository. Each answer below reports what that reference says.

**Which events should an app in the Zoom Client subscribe to?**
It names `onEngagementStatusChange` and `onEngagementContextChange`. An app that leaves out variable change events still fits, because those are optional.

**Which Web Campaign SDK methods are listed, and when are they called?**
There are five: `open`, `close`, `show`, `hide` and `endChat`. They are called once `zoomCampaignSdk:ready` has arrived, so a reviewer should look for that wait ahead of any call.

**What does a Smart Embed integration have to do?**
It loads the Smart Embed iframe first and then listens for the iframe's `message` events. Requests of three kinds need a response: init, search and control. The last step maps engagement and contact data to entities in the CRM or the app.

**How should session data be stored?**
Every piece of it is keyed by `engagementId`.

**What is expected of event handlers?**
They should be re-entrant, meaning safe to enter again while an earlier call is still running, and idempotent, meaning that repeating the same call does not change the outcome.

**Where does cleanup belong?**
The `end` status marks the boundary. A reviewer should confirm that cleanup is tied to that status.